Money in a Microsoft Advertising (Bing Ads) account can be lost on search terms that cost something yet never convert, on irrelevant themes, and on weak syndicated search partner sites. A skill in the Claude marketplace plugin Microsoft Ads Skills by PaidSync.ai finds these kinds of wasted spend, grouping the irrelevant themes by word. Its name is `microsoft-search-terms-waste`.